**Q: Size limit per file when moving from standalone Claude Design to Claude? Also, some of my uploads are marked "Duplicate." Safe to skip?**

A single file can be up to 32 MB.

Skipping the duplicates is fine. When a project is too large, the file list can show items in your uploads folder marked "Duplicate." Each one is an exact copy of another file that does move, so the project can move without it.

Watch for one naming conflict as well: if a file and a folder share the same name, the project can't move until you rename or delete the file. Download the project before removing anything so you keep a copy. Fixing files in the standalone version requires a paid plan.